**`temperature` and `top_p` limits in the OpenAI SDK compatibility layer**

The `temperature` and `top_p` fields are restricted on certain models in the Claude API's OpenAI SDK compatibility layer, which lets official OpenAI SDKs call Claude. On Claude 4.7 and later models and on Claude Mythos Preview, a `temperature` below 1 returns a 400 error. A `top_p` set to anything other than `0.99` does the same on those models. The recommended handling is to omit both fields from the request.